**How to file a bug report for Claude Code Action**

Claude Code Action is a general-purpose Claude Code action for GitHub pull requests and issues that can answer questions and implement code changes. Its repository, anthropics/claude-code-action, provides an issue template named "Bug report" at `.github/ISSUE_TEMPLATE/bug_report.md`. The template applies the label `bug`. To fill it in, work through its headings in order.

1. Under **Describe the bug**, write a clear and concise description of what the bug is.
2. Under **To Reproduce**, list the steps that produce the behavior. The placeholder steps are "Go to '...'", "Click on '....'", "Scroll down to '....'" and "See error".
3. Under **Expected behavior**, say briefly and clearly what you expected to happen.
4. Add images under **Screenshots** if they apply and help explain the problem.
5. Under **Workflow yml file**, consider pasting your full Claude `workflow.yml` file. The template makes this suggestion on one condition, which is that the file is not sensitive.
6. Under **API Provider**, indicate which provider you use. The choices are Anthropic First-Party API, which is marked as the default, AWS Bedrock and GCP Vertex.
7. Put any other context about the problem under **Additional context**.

The provider choices appear in the template as follows:

```
**API Provider**

[ ] Anthropic First-Party API (default)
[ ] AWS Bedrock
[ ] GCP Vertex
```